A real-estate listing service saves the brochures that its Claude agent produces in Claude Managed Agents. During code review, someone notices that local paths are built from whatever name each brochure arrived with.

That name is `entry.filename()`, and the agent or the uploader chose it, not the service's code. With the Anthropic Java SDK, save each session file under `entry.id()` instead, in a directory named for the session. Here `page` is the beta session-scoped listing from `client.beta().files().list(...)`:

```java
var outDir = Files.createDirectories(Path.of("session_files", session.id()));
for (var entry : page.autoPager()) {
    if (!entry.downloadable().orElse(false)) continue;
    try (var download = client.files().download(entry.id())) {
        Files.copy(download.body(), outDir.resolve(entry.id()), StandardCopyOption.REPLACE_EXISTING);
    }
    System.out.println(entry.id() + " " + entry.filename());
}
```

Printing the ID beside the filename records which saved file corresponds to which brochure name.